`client.files().upload()` is the middle step of using a file in a Claude message with the Anthropic Rust SDK (beta). It takes an `Upload`, the value you build from a file on disk or from content in memory, and returns a file with an `id`. The last step passes that ID to `DocumentBlockParam::from_file_id()`, which is how the message refers to the file:

```rust
let upload = Upload::from_bytes("Crabs walk sideways.", "notes.txt").content_type("text/plain");
let file = client.files().upload(upload).await?;
let document = DocumentBlockParam::from_file_id(&file.id);
```